A real estate research tool has an agent that looks up listing prices. To save round trips, the developer buffers requests until five have arrived and replies to them together, oldest first. Sometimes the buffer sticks at three and nothing more comes.

Batching like this works against async tools in Claude Managed Agents, the create-time session setting under which the agent continues while tool calls run. The server can hold back a call until the client has answered others, so a client that waits for more calls may be waiting on something that only its own replies would release. The buffer should go. Replies are accepted while the session is `running`, and their order is free: the third lookup can be answered before the first. Each `user.custom_tool_result` names its call through `custom_tool_use_id`, so the developer sends every result as soon as it is ready.